`response.stop_reason == "pause_turn"` is true when a server-side tool on the Claude API has reached its iteration limit. A manual loop in Python picks the work back up by adding the assistant turn to the history and sending the request again. Nothing else is appended, and in particular no `tool_result` message follows a paused turn.

```python
# inside `while True:`, after the stream completes
if response.stop_reason == "pause_turn":
    messages.append({"role": "assistant", "content": response.content})
    continue  # re-send with the extended history
```